**The draft-content skill: purpose, trigger and inputs**

The marketing plugin in Anthropic's GitHub repository anthropics/knowledge-work-plugins includes a skill named draft-content, a file of instructions that tells Claude how to write marketing copy. It covers six content types: blog posts, social media posts, email newsletters, landing pages, press releases and case studies. Drafts come with channel-specific formatting and SEO (search engine optimization) recommendations. The skill is meant for writing any marketing content, for getting headline or subject line options, and for adapting a message to a specific platform, audience and brand voice.

Two things trigger it. The user can run `/draft-content`, whose argument hint is "<content type and topic>", or can simply ask to draft, write or create marketing content.

Before any writing starts, the skill has Claude collect six inputs and ask for those the user has not supplied:

1. Content type, chosen from the six above.
2. Topic, meaning the subject or theme.
3. Target audience, described by role, industry, seniority and pain points.
4. Key messages, limited to 2-4 main points or takeaways.
5. Tone, such as authoritative, conversational, inspirational, technical or witty.
6. Length, as a word count or format constraint such as "1000 words", "280 characters" or "3 paragraphs".

Tone becomes optional when a brand voice is configured. A brand voice stored in the user's local settings file is to be applied automatically, and Claude is to tell the user that those settings are in use. Without one, the skill supplies a question to ask: "Do you have brand voice guidelines you'd like me to follow? If not, I'll use a neutral professional tone." The specified or default tone is then to be held consistently through the whole draft.